**Files reported as skipped during a rewind**

Seeing files listed as skipped while rewinding a Claude Code session means those files were left as they were. This behavior arrived with version 2.1.326 on November 16, 2026, and it applied under two conditions: the sandbox is on, and the platform is macOS, Linux or WSL. The command that leaves these files alone and reports them is `/rewind`.